A food truck owner asks Claude who he paid for contract work last year, and his accounting connection answers with one line: "Contract labor: USD 7,500". There are no names. The tax-season-organizer skill in Anthropic's small-business plugin anticipates this. It tries the live QuickBooks MCP connector first for vendor-level payment records, and if they come back with name, amount and account category, it uses them directly. A response with only category-level totals and no payee breakdown means the connector does not support vendor-level queries on that account. A 1099 list needs payee-level detail, so the skill asks the user to export a Transaction List by Vendor report, found at QuickBooks → Reports → Expenses → Transaction List by Vendor, filtered to the tax year, and to upload the CSV.